While building a delivery-date calculator for a florist, Hana gets stuck on bookkeeping. Claude, running through Google Cloud's Vertex AI, has asked her Python server to run a function, the function has produced a date, and she can't tell where in the chat history that output belongs, since no person typed it.

In a tool-use conversation loop with Claude, two entries are added each round. Claude's response, including its tool request, goes into the history with the role `assistant`. The tool result blocks, which carry the function output, go in with the role `user` before the next request is sent:

```python
response = chat(messages)
add_assistant_message(messages, response)

tool_result_blocks = run_tools(response)
add_user_message(messages, tool_result_blocks)
```

These helpers are Hana's own code: `add_assistant_message` appends `{"role": "assistant", ...}` and `add_user_message` appends `{"role": "user", ...}` to `messages`.